The approval page is where a customer authorizes your app under Linked billing, a feature of Claude Platform OAuth. As long as the customer stays linked, this page lists only the Claude organization that is already linked and no other. Billing the customer through a different organization of theirs therefore takes two actions: unlink them, then link them again. Claude Platform OAuth is a Beta Service, which means prerelease software. Its endpoints, parameters, and behavior can change during the beta, and it might not be suitable for production use.